**Q: If my legal research tool comes up nearly empty, the privacy-legal PIA skill just falls back on a web search, right?**

Not without asking. The pia-generation skill in Anthropic's claude-for-legal privacy-legal plugin, which drafts Privacy Impact Assessments (PIAs), has a rule called "No silent supplement." It applies when a query to the configured legal research tool returns few or no results on a regime's DPIA (data protection impact assessment) or risk-assessment triggers, or on its lawful-basis rules.

In that case Claude is told to report what was found and stop. It is told not to fill the gap from web search or from model knowledge unless it asks first. The skill's reasoning is that a lawyer decides whether to accept lower-confidence sources.